**Free wins on Claude Platform, listed**

"Free wins" are cost levers that cut spend while output quality holds. There are four: prompt caching, token hygiene, a prompt audit against the model you are running, and batch processing. They move a workload toward the cost-to-intelligence frontier, the line along which one can be bought only with the other. Batch processing has a condition attached: its 50% discount is paid for in latency, so it fits only work that can wait up to 24 hours.